After chatting with her first, bare-bones agent, a computer science student named Aiko worries that giving it a longer prompt and a tool means throwing it away and tracking a new id.

It doesn't, because agents in Claude Managed Agents are versioned. In the research-desk workshop (Anthropic's cwc-workshops repository), Act 1 creates the head of research as an agent that is nothing but a system prompt. When Aiko clicks **Staff the desk** in Act 2, that agent is updated, not replaced. It gains its full prompt and the dispatch tool, `dispatch_analysts`, as a new version of the same agent.

She can check this herself. The Setup tab links every resource to the Claude Console, where she opens the head of research and finds its new version under the agent id she has had since Act 1.